**Guarding the tool executor against refused responses**

Code that dispatches tool calls needs a guard: when a Claude API response is a refusal, none of its tool calls may be executed. After skipping them, the application has to learn whether a different model can pick up the turn. On requests that enable the Resumable Messages beta, the answer is a `type` value, either `available_on_other_model` (handoff is possible) or `unavailable` (it isn't). That value sits in the refusal's `stop_details.resumption` object.